A paid Claude subscription and an internet connection that stays active for the entire session are two requirements for using Claude Cowork. Any of the five paid plans qualifies, so subscribers on Pro, Max, or Ultra have access, as do organizations on Team or Enterprise. Someone who plans to delegate a multi-step task to Claude in Cowork should expect to remain online from the start of the session to its end.